**How calls to the Compliance API are themselves logged**

Every request made to the Claude Compliance API gets an auto-generated log entry in the activity feed at `GET /v1/compliance/activities`. The value from a response's request-id header reappears in that entry as `request_id`, which ties a given call to its record. The entry also stores the requested `url`, the numeric `status_code`, and the `request_method` ("DELETE", "GET", "POST", "PUT" or "unspecified"). A serialized JSON body may appear in the optional `request_body`, which can be null. The type of these entries is `compliance_api_accessed`.